Buckets are chosen one workspace at a time, in the Claude Console or with the Claude Admin API, so each new workspace needs its own storage choice. An organization using Enterprise Frontier Safeguards (beta) can make that choice compulsory: every newly created workspace that keeps Sealed Safety Data must then use a bucket in the organization's own cloud account. The mechanism that requires this customer-owned storage is a policy for new workspaces.